Indentation matters in a Python browser agent on Anthropic's beta browser toolset: creating the runner and iterating over it both happen within the block that holds the driver open. The driver is the provider's object that operates the browser, and the block is a `with` statement, since the driver can be opened as a context manager. Swap the fictional `example_browser_provider` and `ExampleBrowser` for real names.

```python
from anthropic import Anthropic
from example_browser_provider import ExampleBrowser  # made-up provider

client = Anthropic()
with ExampleBrowser() as browser:
    runner = client.beta.messages.tool_runner(
        model="claude-opus-5-6",
        max_tokens=1024,
        tools=[browser],
        messages=[{"role": "user", "content": "Describe the page at example.com."}],
    )
    for message in runner:
        print(message)
```